**What an effort level's name does not promise**

An effort level such as `medium` or `low`, passed in `output_config.effort`, controls how much a model thinks, but the amount is specific to the model. The same level yields a different amount of thinking on Claude Opus 5.6 than on Claude Opus 5.5. A level chosen for the older model therefore needs a fresh evaluation: run several levels, `low` among them, on the application's real tasks and compare quality, tokens, and cost per task.